Dropped thinking blocks invalidate the messages cache in Claude prompt caching and leave the tools and system caches valid. A drop happens when the Claude API removes a thinking block that isn't preserved on a request; the cached prefix then differs from that block's position onward for that request. Blocks that the receiving model can read cause no invalidation when they are passed back unchanged.